A desktop administrator named Helge set `CLAUDE_CODE_DISABLE_NONESSENTIAL_TRAFFIC` on every developer laptop. Some developers now see a percentage and a reset date for their allowance but no dollar figures, while colleagues on newer installs see both.

The difference is the Claude Code version. The percentage of a Claude apps gateway spend cap arrives in response headers, but Claude Code fetches the dollar amounts with a separate request to the gateway. Before v2.1.295, Claude Code skipped that request when the variable was set, so `/usage` and the status line showed only the percentage and the reset date. From v2.1.295 on, Claude Code sends the request even with `CLAUDE_CODE_DISABLE_NONESSENTIAL_TRAFFIC` set.

Helge can keep the variable and update the older laptops to v2.1.295 or later. Dollar amounts also require the gateway server to run v2.1.284 or later.